**The `enforcement_status[]` filter of List User Profiles**

`enforcement_status[]` is an optional query parameter on the Claude API's `GET /v1/user_profiles`. It narrows the list to user profiles whose `enforcement_status` field matches a given value: `unrestricted`, `pending`, `restricted` or `banned`. Repeating the parameter matches profiles with any of the values supplied. Under the `user-profiles-2026-09-04` beta header and earlier beta headers, the parameter is rejected with `invalid_request_error`.

```http
GET /v1/user_profiles?enforcement_status[]=pending
```